The optional `workspace_id` argument of a `platform = "bedrock"` block selects which Amazon Bedrock project the Anthropic Terraform provider works in for Claude Managed Agents on Amazon Bedrock. It takes either `default` or a project ID that begins with `proj_`. Leave the line out and the provider falls back to `default`. The provider doesn't verify that the project you name exists. This block names a project explicitly:

```hcl
provider "anthropic" {
  platform       = "bedrock"
  aws_region     = "us-east-1"
  aws_account_id = "123456789012"
  workspace_id   = "proj_01AbCdEf23GhIj"
}
```